Work on Shopify collections from Claude is split across five tools whose names state their actions: `search_collections` to search, `get-collection` to get one, `create-collection` to create, `update-collection` to update and `add-to-collection` to add to a collection. These five make up the collection tools of the Shopify plugin, out of the 24 tools in its Claude marketplace listing.